**Q: Docker commands to build and push the Claude Gateway image for the Cloud Run Terraform example?**

In the anthropics/claude-code example, run these from `examples/gateway/gcp/terraform/`, after the Artifact Registry repo exists and the Claude Code linux-x64 binary has been downloaded to `../claude` and verified. `VERSION` holds that release's version, and `<project>` is your Google Cloud project:

```bash
gcloud auth configure-docker us-east5-docker.pkg.dev --quiet
docker build --platform=linux/amd64 --provenance=false \
  -f ../Dockerfile -t "us-east5-docker.pkg.dev/<project>/claude-gateway/gateway:${VERSION}" ..
docker push "us-east5-docker.pkg.dev/<project>/claude-gateway/gateway:${VERSION}"
```

The `gcloud` line configures Docker authentication for `us-east5-docker.pkg.dev` ahead of the push. The build targets `linux/amd64`, passes `--provenance=false`, uses the Dockerfile one directory up and takes that parent directory as its context. Terraform does not perform these steps for you.